**Postmortem question. An MCP tunnel server cert lapsed on us even though renewal is supposed to happen daily. Where's the evidence of why? We have both Helm and Compose installs on Claude Enterprise.**

The place to look differs by install type.

On Helm, read the logs of the failed Jobs that belong to the renewal CronJob, which is `mcp-tunnel-cert-renew` under the default install name. Also check the `cert-renew` rule in the egress policy.

On Docker Compose, check the renewal schedule.

The same checks serve when a renewal that you ran by hand was stopped. They make up the last step of the recovery for a certificate that the setup component issues, after the new certificate is in use, and you should correct what you find.